**Do I need an API key to hook Payhawk up to Claude?**

No. The Payhawk plugin for Claude connects with your Payhawk login via OAuth, an authorization standard in which you sign in to grant access, and the marketplace listing says there are no API keys to manage. The prerequisite it does state is an active Payhawk account. Payhawk is a spend management platform, and once connected you can ask Claude about expenses, corporate cards, balances, budgets, suppliers and subscriptions. Write actions through the plugin are limited to what you could already do in the Payhawk app.